Mei is a freelance developer whose working hours are scattered across client projects. She has a question about how cancellation should behave on a Model Context Protocol (MCP) connection, and she would rather write it down and read replies later than wait for a live call.

Cancellation and termination fall within the scope of the MCP Transports Working Group, the group that evolves how MCP transports frame and deliver messages. Besides its weekly meeting, the group discusses topics asynchronously in the `#transports-wg` channel on the MCP Discord. Mei opens https://discord.gg/modelcontextprotocol, finds `#transports-wg`, and posts her question there, where it sits alongside the group's other written discussion and does not depend on everyone being online at once.